**Get Slack Channel with curl**

Get Slack Channel, a beta Claude API endpoint that returns one Slack channel set up for Claude Tag, can be called from a shell with curl. `$ID` holds the channel's identifier, which starts with `slch_`, and `$ANTHROPIC_API_KEY` holds the API key, which is passed as a Bearer token in the `Authorization` header.

```bash
curl https://api.anthropic.com/v1/organizations/claude_tag/slack_channels/$ID \
    -H 'anthropic-version: 2026-10-21' \
    -H 'anthropic-beta: experimental-claude-tag-2026-10-21' \
    -H "Authorization: Bearer $ANTHROPIC_API_KEY"
```